`client.Messages.*` and `client.Beta.Messages.*` are the two client paths for Messages calls in the Anthropic C# SDK for the Claude API. The first path works with non-beta types, which come from `Anthropic.Models.Messages`. The second is the beta path, and it works with the types defined in `Anthropic.Models.Beta.Messages`.

```csharp
// File that calls client.Messages.*
using Anthropic.Models.Messages;
```

```csharp
// File that calls client.Beta.Messages.*
using Anthropic.Models.Beta.Messages;
```